`claude-haiku-5-5` is the model that the inference credential of a self-hosted Claude Managed Agents server must be able to call for risk detection checks. The inference provider's requirements must also be met. If a check fails again after a retry, search the server log for `call failed`. The `status` value on those lines is your inference provider's answer.